**Profile: a product manager and an engineer in Rakuten's "AI-nization"**

"AI-nization" is the company-wide strategy of Rakuten, a global technology company with over 70 businesses in e-commerce, travel, fintech, digital content and communications. The strategy took Rakuten from speeding up software development with Claude Code to building agents on Claude Managed Agents for employees in every business function. Yusuke Kaji, General Manager of AI for Business, used two colleagues to illustrate the result in a Q&A with Anthropic.

**Shoko Sakamoto, product manager.** Kaji calls power users who contribute across domains far beyond one specialty "Galileo," and Sakamoto was his example. Working by herself with agents, she built FinOps (cloud financial operations) pipelines across multiple public clouds. She fetched data from their APIs, built dashboards from scratch to monitor trends and implemented customized views for various stakeholders. She also set up ambient agents with observability skills, which tracked anomalies in the products she managed and notified her when something came up. According to Kaji, she oversaw major releases every two weeks, where this used to take a quarter, while ensuring that growth was financially sustainable.

**Tanapat Ratana, lead of the Applied AI Group.** Kaji credited engineers like Ratana with making this possible. Ratana designed an agent that investigates production exceptions, delivers root cause analysis to Slack and self-improves from feedback. He distributed it across teams so that non-engineers such as Sakamoto could set it up on their own products without depending on the engineering team.